**`Unrecognized key(s) in object: 'assume_role'` with Mantle**

A Claude apps gateway that exits at startup with `Unrecognized key(s) in object: 'assume_role'` after a role is added to a Mantle upstream is running a release earlier than Claude Code v2.1.318. From that version on, requests to Amazon Bedrock's Mantle endpoint can go through an assumed IAM role, and `session_name` can give each developer their own session for cost attribution. The keys are those a `bedrock` upstream uses (`role_arn`, `external_id`, `session_name`), set in the `mantle` upstream's optional `assume_role` block.